An engineer working on keys, storage, or Safety Cases for a Bedrock deployment needs instructions written for that platform. Apart from the Bedrock setup page, the pages of Anthropic's guide describe the Claude Console, so Amazon Bedrock users turn to AWS for these subjects. The document is at https://docs.aws.amazon.com/bedrock/latest/userguide/anthropic-efs-enterprise-data-controls.html, and it is also AWS's setup guide for Enterprise Frontier Safeguards (EFS), currently a beta on Bedrock.